**Q: Is there a walkthrough for letting Claude query our BigQuery data in plain language?**

A: There is a hands-on tutorial for this, listed among the training resources on Anthropic's Claude on Google Cloud page. It shows how to connect Claude to BigQuery through Cloud API Registry. In the tutorial you build an agent that does three things using natural language: it discovers datasets, reads schemas, and runs SQL queries. Cloud API Registry is the route by which Claude reaches BigQuery in this setup. The tutorial is a separate resource from the complimentary certification course on deploying Claude on Google Cloud.